**Q: Our bootstrap endpoint issues a new gateway token on every call and revokes the previous one. Will that work with the Claude Office add-ins?**

No, keep earlier tokens valid until they expire. In a third-party deployment, Claude for M365 makes extra bootstrap calls when a user selects New chat, starts a chat's first message, or opens a list of skills. From those responses it uses only the `skills` array and doesn't apply a token or any other setting. Revoking on every call would invalidate the token the add-in still holds.

Retries add to the calls you see. The add-in retries such a call up to three times if the endpoint can't be reached or answers with a 5xx, 408, 425, or 429 status. Skill file downloads aren't retried.